Seeing the same person more than once in a per-user token ranking is expected when the request set `group_by[]` (breakdown by dimension) or `bucket_width` (breakdown by time bucket); without either, a user occupies a single row. The person behind a row is named in `actor`, which is a `user_actor` in all cases. The list itself, sorted on `order_by` in the `order` direction, is the `data` field returned by the legacy Claude Enterprise endpoint `GET /v1/organizations/analytics/user_usage_report`, callable with a `read:analytics` API key.